Three extensions go onto an MCP tunnel's server certificate when an operator signs it by hand (MCP tunnels: research preview, Claude Platform): `subjectAltName = DNS:${TUNNEL_DOMAIN},DNS:*.${TUNNEL_DOMAIN}`, `authorityKeyIdentifier = keyid,issuer` and `extendedKeyUsage = serverAuth`. Write those lines into one file and hand it to the signing command. This approach runs on OpenSSL 1.1.x, whereas `-copy_extensions` needs version 3.0 or newer. The option that does it is `-extfile data/tls.ext`:

```bash
openssl x509 -req -in /tmp/server.csr \
  -CA data/ca.crt -CAkey data/ca.key -CAcreateserial \
  -out data/tls.crt -days 90 -extfile data/tls.ext
```